**Q: Does the `rfq-to-quote` skill email the customer its clarifying questions itself? I'd rather it didn't.**

It doesn't. Step 4 of this Claude for Manufacturing skill drafts the open questions as sendable email text, and the estimator sends them at Gate 1, the first approval gate. The skill sends nothing to the customer. The drafted questions include a drawing with no revision and any change the customer says is pending. When the estimator says the questions have gone out, the skill records `questions_sent_at` and `_by`, and records Gate 1 in `gates_passed`.